Four things mark an eval for a Claude app as finished: example inputs that the app's owner has looked over, a way of grading outputs that the owner has checked and accepted, a runnable script, and a baseline score. A script and a score are not enough while the owner's approvals are still open, since handover follows those sign-offs. This is the handover condition of the claude-api skill's `/claude-api build-eval` workflow.